**How do I retire a federation rule through the Claude API? I've got the rule's ID but can't figure out where to send it.**

Send a POST request to the Archive Federation Rule endpoint and put the rule's ID in the path:

```
POST /v1/organizations/federation_rules/{federation_rule_id}/archive
```

The path parameter `federation_rule_id` is a string naming the rule to archive, for example `fdrl_01SDCCSbTxrXDpWc1phhtcfK`. A federation rule is the authorization rule that binds an external OIDC identity to Anthropic. The call must be authenticated with an OAuth access token carrying the `org:admin` scope, because Admin API keys are not accepted. Once the rule is archived, token exchange through it stops immediately.